The cloud environment in the unified Claude experience (Chat and Cowork unified on Team plans) is where longer tasks run. It is isolated: each chat that needs one gets a virtual machine of its own, managed by Anthropic. The machine doesn't stay on indefinitely. After a few minutes idle it is stopped, and its disk is saved as an encrypted snapshot. The environment expires 30 days after it was created.